**Some MCP requests I handle take a long time, and the other side just sits there with no feedback. Is there a standard way to say "still working, this far along"?**

Yes, send a progress notification. The Model Context Protocol (MCP) spec 2026-07-28 defines `ProgressNotification`, an out-of-band notification that informs the receiver of a progress update for a long-running request. Its method is `notifications/progress`:

```ts
interface ProgressNotification {
  jsonrpc: "2.0";
  method: "notifications/progress";
  params: ProgressNotificationParams;
}
```

The `params` member is required and has the type `ProgressNotificationParams`, which carries the details of the update. As a JSON-RPC notification, it does not expect a response from the receiver.